**Someone told me Claude Tag got roughly 30% better at knowing when to speak up in Slack. True?**

Yes, that is the figure Anthropic gave. In its Claude changelog entry of August 13, 2026, Anthropic said that Claude Tag is "about 30% better at knowing when to respond and when to stay quiet." The claim covers both sides of the decision, replying and holding back. It came with a beta update for Team and Enterprise accounts, under which Claude Tag stopped judging each Slack message on its own and began using context from the entire channel, its memory, and the user's standing instructions.